**Verbatim and public fields compared: claim entries in Clinical Trial Forecast**

In the Clinical Trial Forecast skill, part of Anthropic's anthropics/life-sciences GitHub repository, a claim-extraction step reads the forecast report from a file and lists its checkable claims, one entry for each. The prompt for this step, stored in the skill's `reference/inline_prompts.md`, has Claude write every claim twice: once as the report words it and once as a public restatement.

| | Verbatim pair | Public pair |
|---|---|---|
| Field names | `claim` and `context` | `public_claim` and `public_context` |
| Wording | The claim's exact text, never paraphrased, with the surrounding 1-2 sentences | The same checkable assertions, restated |
| Main requirement | The claim matches the report's own words | The text stands alone, and nothing confidential leaves the project |

Each entry also carries the section name and the kind of claim.

The second pair exists because of how checking works in this skill. Its claim checkers may use outside sources. They work from public material and never see the report, so a restatement cannot lean on the report's neighbouring text to be understood.

Restating a claim does not loosen its public details. The prompt says: "The trial, the drug and every public fact keep their names and numbers exactly." The two pairs therefore assert the same checkable things, and they differ in wording and in the removal of confidential material from the public pair.